**Why 1M options remain in `/model` behind a gateway**

Seeing `[1m]` entries in Claude Code's `/model` picker isn't proof that a 1 million token request will go through. Behind an LLM gateway, with a saved claude.ai login still acting as the credential, no usage-credit check takes place, and success or failure is up to the gateway. Plan requirements for the Opus 4.6 and Sonnet 4.6 variants are verified solely when Claude Code talks straight to the Anthropic API. The gateway setup is the one created by pointing `ANTHROPIC_BASE_URL` at it.